One hour is how long a Zoom access token lasts, whichever of the four supported OAuth flows issued it. Fifteen years is the refresh lifetime attached to three of those flows: Device Code, Authorization Code and Authorization Code + PKCE. The fourth, Server-to-Server OAuth, has no refresh figure beside it. Both numbers are the ones stated by the authentication-flows guide in the Zoom plugin's rest-api skill, in Anthropic's knowledge-work-plugins repository.